**Worked Example: Planning a PDF Rotation Skill**

Suppose an author finds that the same code for rotating PDFs keeps being rewritten and decides to build a skill, a self-contained package that extends Claude's capabilities. The skill-creator skill in Anthropic's financial-services repository offers a way to reason about the design.

*What will the skill provide?* The guide lists four contributions: specialized workflows (multi-step procedures for specific domains), tool integrations (instructions for specific file formats or APIs), domain expertise (company-specific knowledge, schemas, business logic) and bundled resources (scripts, references and assets for complex and repetitive tasks). A PDF skill involves a file format and a repetitive task, so tool integrations and bundled resources apply.

*Is a script warranted?* The guide gives two triggers for the `scripts/` folder: repeated rewriting of the same code, and a need for deterministic reliability. The first is met, and the guide's own example is `scripts/rotate_pdf.py`. Such a script is token efficient and deterministic and may run without being loaded into context, although Claude may still have to read it for patching or environment-specific adjustments.

*How tightly should it be specified?* Specificity should match the task's fragility and variability. If the author judges the operation fragile and error-prone, considers consistency critical, or needs a specific sequence followed, the task resembles the guide's narrow bridge with cliffs, and low freedom fits: a specific script with few parameters. If a preferred pattern exists, some variation is acceptable, or configuration affects behavior, medium freedom fits, meaning pseudocode or a script with parameters. The guide's open field, where many routes work, stands for high freedom.